"The history just got boiled down to a summary, so now is a safe time to swap things around." That was the reasoning behind a sailing route planner that added a tide lookup function right after its long chat was shortened.

The shortening is compaction on the Claude Messages API, which summarizes a conversation at a token threshold. It did not make such edits safe in Anthropic's November 9, 2026 test on Claude Opus 5.5 and Claude Fable 5.2, run with adaptive thinking and `prefix_mismatch_behavior` set to `"error"`. The compaction reply held a compaction block and then a thinking block. Returning that reply with one new user turn succeeded. Returning it with a tool added to `tools`, or with a reworded system prompt, got a 400 error. One such conversation counted per model.

Under those settings, the planner should list the tide tool from its first request.